**Q: I usually click through setup wizards and fix things afterward. Any reason not to do that with Enterprise Frontier Safeguards on Claude Platform?**

Yes, a good one: several choices in the setup for Enterprise Frontier Safeguards (EFS, in beta) on Claude Platform can't be reversed by you. Linking an organization to your company in the Verification Portal is one. Selecting **Customer use** for an organization is another, and accepting the EFS terms is a third.

The **Customer use** choice has real consequences, because the data retention exemption for Covered Models (models that require data retention) covers only internal use organizations. Plan the setup before you open the prompts, and read what getting access changes for your linked organizations before you accept the terms.